Case lifecycle stages, the steps inside each of those stages, supporting data objects, channels, and personas together make up a full application design that Claude can generate in a single step. The starting point is a user's description of what they want. Claude responds by calling the Blueprint tool, which it reaches through the Pega Blueprint connector listed in the Claude marketplace on claude.com.